**Fixing misread instructions and inconsistent output**

When instructions get misinterpreted, when responses vary in structure or style, or when the output misses what was wanted, one prompting technique addresses all three problems: adding examples to the prompt. The evaluation set of the Claude Cookbook RAG (retrieval augmented generation) guide, dated July 2, 2024 and written in the Claude 3 era, credits examples with cutting down misreadings, keeping format and style uniform, and steering Claude toward the intended result.